# Design Note: An Authorization Server for MCP Clients

**Scope.** This note records decisions for an authorization server, the component that issues tokens, serving Model Context Protocol (MCP) clients under authorization specification version 2026-07-28.

**Baseline.** The MCP-specific requirements are not the whole list. Implementers MUST also follow the security best practices in OAuth 2.1 Section 7, "Security Considerations," so the design is reviewed against both.

**Token lifetime.** Access tokens will be short-lived. The specification makes this a SHOULD, with the purpose of reducing the impact of a leaked token.

**Refresh tokens.** Rotation is a stronger obligation. For public clients, the server MUST rotate refresh tokens in the manner described in OAuth 2.1 Section 4.3.1, "Token Endpoint Extension."

**Redirect URI validation.** An attacker may craft a malicious redirect URI that leads users to a phishing site. Two rules address this open redirection risk. MCP clients MUST have their redirect URIs registered with us, and our server MUST validate the exact redirect URI against those pre-registered values.

**Redirecting the user agent.** Precautions against redirecting to untrusted URIs are mandatory, following the suggestions in OAuth 2.1 Section 7.12.2. The design distinguishes two cases:

- When the server trusts the redirection URI, it redirects automatically. Trust is the only condition under which it SHOULD do so.
- When the server does not trust the URI, it informs the user and relies on the user to decide correctly. The specification permits this option with a MAY.

**Discovery.** If we provide OpenID Connect Discovery 1.0, our metadata MUST include `code_challenge_methods_supported`. MCP clients use that field to verify support for PKCE, which protects authorization codes, and they MUST refuse to proceed without it.